**Troubleshooting: the `thinking` field is an empty string**

**Symptom.** You call the Messages API with `claude-opus-5-6` and `thinking: {"type": "adaptive"}`, which lets Claude reason before answering. The response begins with this block, and a normal `text` block with the answer follows it:

```json
{
  "type": "thinking",
  "thinking": "",
  "signature": "EosnCkYICxIMMb3LzNrMu..."
}
```

**Cause.** Nothing has failed. By default, Claude thinks when the request calls for it and the response leaves the text of that thinking out. The result is a thinking block with a signature and an empty `thinking` string.

**What the block can hold.** Thinking blocks arrive before the answer. Their text is either a summary of the reasoning or nothing, and no block ever exposes the raw thinking. The `signature` is an encrypted copy of the full thinking, and its purpose is to let Claude pick that reasoning up in a later turn. An empty block therefore still has value: add the whole response to `messages`, with thinking blocks unchanged, when you continue the conversation.

**What to do.**

- If your app shows users only the answers, and their quality and cost meet your needs, keep the default and display the `text` block.
- If you want readable reasoning, request a summary by setting `display` to `"summarized"`. In the Python SDK, the argument is:

```python
thinking={"type": "adaptive", "display": "summarized"}
```

With that setting, each thinking block is filled with a readable summary, and the cost is the same as without it.